**Block globally and Allow policy files**

**Block globally** is the control that turns off Claude Approvals, the GitHub check that reports who still has to approve a pull request, for the whole Claude organization. It sits in the **Approve** row at **Organization settings > Claude Ship** (claude.ai/admin-settings/claude-ship), and using it takes an Owner role or the Claude Ship Admin permission. To turn Approvals back on, click **Allow policy files** in the same row.